**Code review nit: can I delete `thinking: {"type": "adaptive"}` from our Claude Opus 5.6 calls?**

*Worried that removing it changes the output or costs us cache hits.*

You can delete it or keep it. Claude Opus 5.6 thinks adaptively by default, meaning that Claude determines whether and how much to think. On any model that thinks by default, a Messages API request with `{"type": "adaptive"}` is equivalent to one without the field, both in behavior and for caching.

Check whether the same code ever targets a model that is off by default, though. On Claude Opus 4.8, Opus 4.7, Opus 4.6 and Sonnet 4.6, that line is what turns adaptive thinking on, so dropping it there would leave thinking off.